A federal program office shares one purchase of Claude among four organizations. Its director wants one level of access reserved for the research and policy groups only. So far the administrator, Andre, has relied on emails asking the other two groups not to use it.

Claude for government can enforce this through seat allocations. An organization can place people on a seat tier from the pool only while it holds seats on that tier. If Andre can change the billing account's allocations, he opens the **Seats** page in the tenant admin portal, sets the tier to 0 under each excluded organization's name, and clicks its **Save**. If an organization already uses the tier, he first gives it enough seats on another one and has its owners move their group mappings, the **New members start here** mark, and remaining people there.